**Briefing: the Nutshell CRM listing in the Claude marketplace**

*What it is.* Nutshell CRM is a listing in the Claude marketplace, found at claude.com/marketplace/plugins/nutshell-crm. CRM stands for customer relationship management, the kind of system in which a sales team keeps its records of customers and deals. The listing links Claude to a user's own Nutshell account. With that link in place, the user can search leads, contacts and companies, pull sales reports and review deal timelines, all from inside the chat. The page carries an "Add to Claude" link.

*What the listing claims.* In the listing's words, "Nutshell brings your CRM into the conversation." It says that a connected account lets a person ask Claude about their pipeline (the set of deals in progress), look up contacts, track leads and surface sales insights without leaving the AI tool. Three situations are offered as examples: getting ready for a call, checking the status of a deal and reviewing how a team is performing.

*What it provides.* The listing names 11 tools, meaning operations made available to Claude through the connection. Sorted by the way their names begin, they fall into three groups:

- Two have single-word names: `fetch` and `search`.
- Three start with `get_`: `get_entity_custom_fields`, `get_individual_entities` and `get_user`.
- Six start with `nutshell_`: `nutshell_events`, `nutshell_leads_report`, `nutshell_list_entity`, `nutshell_list_entity_field_info`, `nutshell_list_entity_from_saved_filter` and `nutshell_saved_filter`.

The listing gives these tools by name only and does not describe each one individually.